A staff trainer at a university finds written descriptions of software hard to teach from. Before she explains a new Claude feature to colleagues, she wants to watch one used from start to finish, and she has questions she would like to put to a person.

The announced format of Anthropic's webinar "Claude Rearview Roadmap Review: November 2026" included both things. One launch was to get a full live demo showing how it works end to end, and 15 minutes were set aside for open Q&A. The full demo was promised for a single launch, and the announcement did not name which one, so she could not know in advance whether it matched her training plans. The session, hosted by the Anthropic product team, was scheduled for November 19, 2026, from 1:00 to 2:00 PM PT.